**`judge_model` and `judge_usage` as separate fields**

`judge_model` stores which model graded an eval output, and `judge_usage` stores the tokens that grading consumed. They apply when an LLM judge scores the results of a Claude application. Keeping them apart from the variant's own tokens and cost matters because judge spend added to a variant's total can hide or dampen the cost difference between variants, which is the difference the eval is supposed to show.